**Q: A teammate mentioned a "credit token" on refused Claude requests. What is it, and what should I check before retrying?**

The token belongs to fallback credit on Claude Platform. A refusal can have a credit token, and redeeming it on a retry is subject to rules. Three checks apply:

1. **Whether there is a token.** Rules define when a refusal has one, so don't count on its presence.
2. **What the retry must match.** Redemption puts matching requirements on the retry.
3. **Your mode and platform.** How fallback credit is handled is specified for each mode and each platform.

Anthropic's "Fallback credit redemption" reference covers all three, so compare your retry logic against it.